**The two jobs of a `models.settings` entry**

An entry of `models.settings` either adds a model to the built-in catalog of a self-hosted Claude Managed Agents server or changes a model that the catalog already contains. Entries are keyed by model ID and are written in the YAML settings file. For a catalog model, an entry can be short: any field that it leaves out, such as `thinking` or `max_tokens`, keeps its built-in value.